Cutting the identifier short seemed like an easy fix to the developer of a solar installer's proposal writer. The service's SPIFFE ID, assigned by Idira Secure Workload Access, has a changing pod name partway through, and the part that distinguishes this service from its neighbours comes after it.

In a Workload Identity Federation rule for the Claude API, this case takes two pieces. Put the `*` in `subject_prefix` at the position where the pod or container name appears. Then add a `condition` to the rule that checks the rest of the ID.

The developer's shortcut did only the first half. A `subject_prefix` that ends in `*` grants access to every workload whose SPIFFE ID starts with that prefix, so the `condition` is what narrows the rule back to the proposal writer.